# How to define a custom tool for the Claude beta Messages API

A custom tool (`BetaTool`) is an entry in the `tools` array of a request to Anthropic's beta Messages API.

**1. Name it.** The `name` field is required. It must be 1 to 128 characters long and match `^[a-zA-Z0-9_-]{1,128}$`. The model calls the tool by this name, which also appears in `tool_use` blocks.

**2. Define the input.** The required `input_schema` is a JSON schema with `type: "object"` and optional `properties` and `required`. It fixes the shape of the `input` that the tool accepts and that the model produces. The tool's own `type` is optional and can be `"custom"` or null.

**3. Describe it.** Although `description` is optional, Anthropic's API reference advises making it as detailed as possible, on the grounds that more information about what a tool is and how to use it improves the model's performance. Natural language there can reinforce important aspects of the schema.

**4. Add optional controls.** Setting `strict` to true guarantees schema validation on tool names and inputs. The `allowed_callers` array accepts `"direct"`, `"code_execution_20250825"`, `"code_execution_20260120"` and `"code_execution_20260521"`.

```json
{
  "type": "custom",
  "name": "lookup_order",
  "description": "Returns the status of one order. order_id is the full order number as a string.",
  "input_schema": {
    "type": "object",
    "properties": {"order_id": {"type": "string"}},
    "required": ["order_id"]
  },
  "strict": true,
  "allowed_callers": ["direct"]
}
```

**5. Decide how tools are used.** `BetaToolChoice` has four variants. `BetaToolChoiceAuto` leaves the decision to the model, `BetaToolChoiceAny` calls for any available tool, `BetaToolChoiceTool` calls for a specific tool, and `BetaToolChoiceNone` means no tools are used at all.